`CreateInference`, `CountTokens`, `GetModel`, `ListModels` and `GetWorkspace`, allowed on a workspace ARN, form the minimal IAM policy for synchronous inference against one production workspace on Claude Platform on AWS:

```json
{
  "Version": "2012-10-17",
  "Statement": [
    {
      "Effect": "Allow",
      "Action": [
        "aws-external-anthropic:CreateInference",
        "aws-external-anthropic:CountTokens",
        "aws-external-anthropic:GetModel",
        "aws-external-anthropic:ListModels",
        "aws-external-anthropic:GetWorkspace"
      ],
      "Resource": "arn:aws:aws-external-anthropic:us-west-2:123456789012:workspace/wrkspc_01AbCdEf23GhIj"
    }
  ]
}
```

The policy assumes AWS SigV4 authentication. A principal using an API key needs one more `Allow` statement, granting `aws-external-anthropic:CallWithBearerToken` with `Resource: "*"`.